# Exercises: beta headers on Claude Opus 5.6, with answers

Each exercise describes a Messages API request being migrated to Claude Opus 5.6.

**1.** A Claude Opus 4.7 service sends a beta header to obtain the 1M token context window. What happens to it?

*Answer:* Delete it. Claude Opus 5.6 serves the whole 1M window with no beta header. The same cleanup applies to code from Claude Opus 4.6.

**2.** A Claude Opus 4.1 request carries `interleaved-thinking-2025-05-14`, `token-efficient-tools-2025-02-19`, and `output-128k-2025-02-19`. How many remain?

*Answer:* None. All three are removed.

**3.** Which headers does a Claude Opus 4.5 request drop?

*Answer:* `interleaved-thinking-2025-05-14` and `effort-2025-11-24`.

**4.** An Opus 4.5 or 4.1 request sends `fine-grained-tool-streaming-2025-05-14`. It defines four tools, and one needs fine-grained streaming. What replaces the header?

*Answer:* A per-tool setting. Put `eager_input_streaming: true` on the one user-defined tool that needs it.

**5.** After exercise 2, the request uses no beta feature at all. What else changes?

*Answer:* Send it through the SDK's standard Messages method.

**6.** The team from exercise 5 then wants the model to know how many tokens it may spend across a full agentic loop. Which feature fits, and what does it need?

*Answer:* A task budget. The feature is in beta and needs the `task-budgets-2026-03-13` header, so that request uses a beta feature again and the condition in exercise 5 no longer holds. Task budgets are suggested for anyone migrating from Claude Opus 4.8, 4.7, 4.6, 4.5, or 4.1.